**Searching for the largest width that passes**

Finding Claude's target size for an oversized image is a search over candidate widths. Each candidate gets the height `max(round(width / aspect), 1)` and passes if both sides, rounded up to multiples of 28, stay within the edge limit and `ceil(w / 28) * ceil(h / 28)` stays within the token limit. Halving the range locates the largest passing width, and tall images are turned sideways first. In Python, this model of the Claude API's pre-padding resize is `resized_size`.

```python
import math

def resized_size(width, height, max_edge, max_tokens):
    def fits(w, h):
        return (math.ceil(w / 28) * 28 <= max_edge and math.ceil(h / 28) * 28 <= max_edge
                and math.ceil(w / 28) * math.ceil(h / 28) <= max_tokens)
    if fits(width, height):
        return width, height
    if height > width:
        h, w = resized_size(height, width, max_edge, max_tokens)
        return w, h
    aspect = width / height
    lo, hi = 1, width  # lo always fits; hi never fits
    while lo + 1 < hi:
        mid = (lo + hi) // 2
        if fits(mid, max(round(mid / aspect), 1)):
            lo = mid
        else:
            hi = mid
    return lo, max(round(lo / aspect), 1)
```